**Q: I'm new to Claude Code. Is a personal Claude login the only way in, or can my whole team use something else?**

A personal login is only one of the options, because Claude Code supports several authentication methods and the right one depends on your setup. If you work on your own, you can log in with a claude.ai account. Teams have more choices: Claude for Teams or Enterprise, the Claude Console, or a cloud provider such as Amazon Bedrock, Google Cloud's Agent Platform, or Microsoft Foundry. For your team, that means you can sign people in through a Teams or Enterprise plan, through Console credentials, or through one of those cloud providers.